A documentary editor wants Claude to read every interview transcript from a shoot, about 700,000 tokens, and find recurring themes. The tool's developer has been slicing the material into small pieces on the assumption that huge prompts cost more per token.

On Claude 4.6 and later models, and on Claude Mythos Preview, that assumption is wrong, with one exception. These models include the full 1M token context window at standard pricing, so a 900k-token request pays the same per-token rate as a 9k-token request. Prompt caching and batch processing discounts also apply at standard rates across the whole window. On Claude Opus 4.8, for example, all the transcripts can go in one request at the ordinary rate.

The exception is Claude Haiku 5.5, which charges higher prices on a request whose prompt is over 100,000 tokens.